To see risk, deadlines and stale matters across a whole litigation portfolio, a Claude for Legal user runs `/litigation-legal:portfolio-status`. Individual matters begin with `/litigation-legal:matter-intake`, which creates matter.md along with a history, and that history gains dated events through `/litigation-legal:matter-update`. Before a call, `/litigation-legal:matter-briefing` prepares an in-depth briefing on a single matter. Archiving with the record retained is the job of `/litigation-legal:matter-close`. These commands are part of Anthropic's litigation-legal plugin, and a lawyer reviews what they produce.